**We'll have a few buckets registered and the IDs are unreadable. Can I label them, and what happens if I don't bother?**

You can, with `display_name`. It's an optional body field on the Claude API's Create External Storage endpoint (`POST /v1/organizations/external_storage`, in beta, with `efs-2026-10-01` in the `anthropic-beta` header), and it holds a human-friendly name of 1 to 255 characters. An empty string falls below the minimum length, so omit the field or send null when you don't want a name.

```json
{
  "provider_config": {
    "type": "aws",
    "account_id": "111122223333",
    "bucket_name": "acme-safety-retention",
    "region": "us-east-1"
  },
  "display_name": "Production bucket"
}
```

If you set no name, the returned External Storage object still has the field, with `display_name` equal to null.